**Stopping stale or reused assertions**

A signed JWT presented to a Claude connector's authorization server must not work twice, after expiry, or before its issue time. Reuse is blocked by storing each issuer's `jti` values until `exp` plus the allowed clock skew and refusing repeats; an absent `jti`, or one the server has no way to check, also means refusal. Timing is enforced by refusing an `exp` in the past or an `iat` in the future, with no more than 60 seconds of skew tolerated. Enterprise Managed Auth, available on Claude Team and Enterprise plans, names these the Replay and Time checks.